An open-source knitting-pattern helper has users who plug in whichever cloud account they already own. Its maintainer wants default models that can shorten long conversations and keep recent reasoning usable, without a pile of per-cloud special cases.

Three models fit. Compaction and preserved thinking, where the API summarizes older turns and thinking blocks in the kept turns can remain valid, is in beta for Claude Opus 5.5, Claude Sonnet 5.5 and Claude Haiku 5.5 on every listed platform: the Claude API, Claude Models on Google Cloud (Google managed), Microsoft Foundry (hosted on Anthropic), Microsoft Foundry (hosted on Azure), Amazon Bedrock and Claude Platform on AWS. It runs through the Messages API with the `compact-2026-09-04` beta header.

The other supported models each miss at least one platform. Claude Fable 5.1, for instance, is absent from Microsoft Foundry (hosted on Azure), and Claude Sonnet 5.6 from Amazon Bedrock.